**First time writing a rubric for a Claude judge. What should a line in it look like?**

Each line should be a concrete claim that the judge can check against the response. Two examples:

- "the response cites at least one source from the context"
- "the response does not fabricate API parameters"

Avoid vague scales such as "rate helpfulness 1-5", which give the judge nothing specific to verify.

This applies to both ways a rubric gets used in a Claude app eval. A pointwise judge reads one output and scores it against the rubric, while a pairwise judge compares two outputs and may be handed a short rubric to guide its choice. Write checkable claims for either one.